**Q: I'm parsing skill-creator's `history.json`. `grading_result` is just won or lost, right?**

No, it has four possible values: "baseline", "won", "lost" or "tie". A parser that handles only wins and losses would miss two of them.

The field belongs to each entry of the `iterations` array in `history.json`, the file where the skill-creator plugin (Anthropic's `anthropics/claude-plugins-official` repository) tracks version progression in Improve mode. In the plugin's example, v0 has no parent and is marked "baseline", while v1 and v2 are both marked "won". A "won" result is separate from being the best version, as v1 shows:

```json
{
  "version": "v1",
  "parent": "v0",
  "expectation_pass_rate": 0.75,
  "grading_result": "won",
  "is_current_best": false
}
```